**Getting consistent default model behavior across Claude Code surfaces**

A Claude Enterprise organization that defines its starting model in two places can get uneven results in Claude Code. On a device whose `managed-settings.json` sets `model`, the CLI and IDE start on that model, while sessions running elsewhere are untouched by the file. To keep behavior consistent on every Claude Code surface, Anthropic's recommendation is to leave the default out of Claude Code managed settings and set it only in Organization settings > Models.